Mapbox describes itself, in its listing in the Claude marketplace, as a provider of location infrastructure for AI. By its own account, this infrastructure enables people to build agents and apps that understand the physical world. The description names four things that make this possible: live maps, place search, routing and current location data.